An IT administrator, Rosa, gets a ticket from a developer whose cooperating Claude Code agents have stopped hearing from each other on a shared build machine. She wants to know where those messages physically go.

The developer is using an agent team, in which a lead and its teammates exchange messages. Claude Code writes each message to the recipient's mailbox file under `~/.claude/teams/{team-name}/inboxes/`. If Claude Code can't create or update that file, the write fails and the recipient receives nothing.

That gives Rosa three example causes to consider: the disk is full, the directory isn't writable, or another agent holds the inbox lock for too long. The first two she can inspect directly on the machine, starting with free space and the permissions on that folder.